The designer of a songwriting app imagines the session recap typing itself out word by word, the way Claude's streamed lyrics do. In the prototype, the recap panel stays empty, because the code only appends incremental fragments.

On-demand compaction (Claude API, beta header `compact-2026-09-04`) does not stream its summary in pieces. When a request with `"compaction": {"type": "summarize"}` is streamed, the `compaction` block arrives whole: a single `content_block_start` event carries the complete block, and `content_block_stop` follows. No `content_block_delta` events are sent at all. The stream may also include `ping` events, either before those two events or between them.

The fix is to read the block from `content_block_start` and to tolerate pings around it. A typing effect would have to be animated in the client from the finished text.